A plugin submission's repository and folder are fixed once the plugin has been submitted to Anthropic's directory through the developer portal (claude.ai/directory/manage). Neither can be edited afterward. Listing a plugin from another GitHub repository, or from another folder in the same one, takes a new submission. The tracked branch or tag, where the directory checks for new versions, is different: it can be changed on the **Settings** tab unless the plugin is with a reviewer.